On an airgapped host, anyone who wants the Claude for Healthcare contracts skill to OCR scanned contracts has to pre-stage a file first, because the first OCR run of liteparse downloads a ~15 MB tesseract language file from a CDN and caches it. Everything else stays local: the documents server opens no outbound connections of its own, it calls the local `lit` and `pdftotext` programs, and `--no-ocr` extraction needs no network. The file to stage is `eng.traineddata`.